**Reviewing a PR that sets compaction `instructions`: what should I look for?**

*The text lists what to preserve (open bugs, file paths) and nothing more.*

Ask the author to add a sentence requesting text only and no tool call. In on-demand compaction on the Claude API (beta `compact-2026-09-04`), custom `instructions` replace the server's summarization prompt entirely, so none of the default wording survives and the developer has to state that requirement. It matters because the request runs with the conversation's `tools`, and a summarization call that ends in `tool_use` yields no `compaction` block. A suitable line: "Write the summary as text only, and do not call any tool." One exception to the replacement: a blank `instructions` value counts as absent, leaving the server's prompt in effect.